Law student Owen keeps his course outlines in Downloads. When he asks his study plugin to look at one, it replies that it can't read the file.

For plugins in Anthropic's Claude for Legal collection (repository anthropics/claude-for-legal), an "I can't read [file]" message most often means that the plugin was installed project-scoped, for one project only, and the file is outside the project folder. The repository's QUICKSTART.md offers two fixes: move the file into the project folder, or reinstall the plugin user-scoped, for all projects.

To switch scope, Owen runs `/plugin uninstall <plugin>` and then `/plugin install <plugin>@claude-for-legal` from his home directory. With the `law-student` plugin, that is:

```
/plugin uninstall law-student
/plugin install law-student@claude-for-legal
```

If the install asks about scope, he picks user scope.